Server-side fallback responds to refusals and to nothing else. In this beta Claude API feature (header `server-side-fallback-2026-07-01`), a request carrying the `fallbacks` field is handed to another model when a safety classifier refuses it. A rate limit error does not count as a refusal, and neither does an overload error. Either one comes back to the caller without any fallback model having been tried, and the caller has to retry the request.